**Do Sonnet 5.5 and Sonnet 5.6 take the same advisors?**

*I assumed the newer Sonnet accepts everything the older one does. Upgrading the main model from `claude-sonnet-5-5` to `claude-sonnet-5-6` with the Claude API advisor tool (beta).*

The lists differ by one entry. As executors (the request `model`), both accept the Mythos and Fable advisors at 5.2, 5.1 and 5, along with `claude-opus-5-6`, `claude-opus-5-5`, `claude-opus-5` and `claude-sonnet-5-6`.

Of the two, only `claude-sonnet-5-5` also accepts `claude-sonnet-5-5` as advisor. If your tool definition names that model, change it during the upgrade or you'll get `400 invalid_request_error`.

Older advisors aren't a fallback: a `claude-sonnet-5-5` executor returns a 400 for Claude Opus 4.8, Opus 4.7, Opus 4.6, Sonnet 5 and Sonnet 4.6, and none of those is valid for `claude-sonnet-5-6` either.